If you need to attach a PDF to a Claude Code prompt, the interface whose attachments cover PDFs as well as images is the Code tab in Claude Desktop; CLI attachments are images, added by paste or drag. If file suggestions fail to appear in the opening message of a Desktop cloud session, that is the one exception to @mention autocomplete, which the CLI and Desktop otherwise both have.